**PKCE in Zoom Apps OAuth**

PKCE stands for Proof Key for Code Exchange. According to the Zoom Apps SDK OAuth reference in the partner-built Zoom plugin for Claude, every Zoom Apps OAuth flow must use it: web-based redirect, In-Client and third-party alike. PKCE works with a pair of values that are handled differently. The verifier is stored server-side and is never exposed to the client. The challenge is the value that gets sent with the authorization request.